**What comes back when I ask the Claude API to count tokens?**

*I expected a breakdown with one number for the system prompt, another for tools and another for messages. Am I parsing the response wrong?*

Your parsing is probably fine, because the response holds a single total. The Token Count endpoint, `POST /v1/messages/count_tokens`, returns a `MessageTokensCount` object with one field, `input_tokens`. That field is a number: the total tokens across the messages, system prompt and tools that you provided. A successful call with HTTP status 200 looks like this:

```json
{
  "input_tokens": 2095
}
```

The endpoint counts the tokens in a Message without creating that Message, so the response contains the count and nothing else.